**Can I use internal article IDs and get them back in citations?**

*Our wiki pages don't have public URLs. I'd like to look each cited page up by ID after Claude answers through the Messages API.*

Yes. A `search_result` block's `source` can be any stable string, including an internal identifier like `kb://article-1234`. When Claude cites that block, the resulting `search_result_location` citation carries a `source` string taken from the original search result, so your ID returns as you supplied it and can drive the lookup. The citation's `title` is likewise the title from the original search result. Note the types: `source` is a string, whereas `title` is a string or null, so your display code should cope with a null title. Citations must be enabled on the search results.